**For Zoom's "Get meeting reports" call I figured the scope must be `report:read:meeting`. Is that the one?**

It isn't. "Get meeting reports" is mapped to `report:read:user:admin` or `report:read:user:master` in the granular OAuth scopes reference of the partner-built Zoom plugin (anthropics/knowledge-work-plugins). The scope you guessed, `report:read:meeting`, is assigned to a different endpoint, "Get meeting detail reports".

Two other report endpoints also have user-themed scope names, and they are easy to mix up with it. "Get active or inactive host reports" takes `report:read:list_users:admin` or `report:read:list_users:master`. "Get sign In / sign out activity report" takes `report:read:user_activities:admin` or `report:read:user_activities:master`.